Developers who want Claude to produce correct C# and JSON for dynamic filtering, sorting, paging, joins or grouping on Entity Framework Core have a marketplace plugin aimed at one particular .NET library that does this work. Both the library and the plugin are called DynamicWhere.ex, and the plugin appears in the Claude marketplace with an "Add to Claude" link.